A sales operations analyst on her company's Team plan wants Claude to produce a slide deck she can share with regional managers. A friend at another company does this regularly, but she isn't sure she has the same option.

Artifacts are the Claude feature for creating and sharing work such as designs, decks, and documents, so a deck for her managers is a job for artifacts. Her plan adds a condition: on Team and Enterprise plans, the admin controls whether designs, decks, and documents are available. If she can't create a deck, the person to ask is her Claude admin, who decides whether these are available to her. To learn how to create and share work as artifacts, she can take the Claude 101 course on Claude Academy.